**Revocation at the issuing service, before the backup is loaded**

Revocation of a vault credential at the service that issued it is the safeguard for the gap between server start and re-pausing in a self-hosted Claude Managed Agents database restore. During that gap, unfinished turns can restart as soon as the servers are up, bringing their model and MCP calls with them. If an agent must not use a given credential even for a few minutes, revoke that credential before you restore the backup.